**Q: When Scholar Sidekick gives me a formatted citation, can I see what produced it?**

Yes. Every formatted response from Scholar Sidekick, an MCP plugin in the Claude marketplace, carries a provenance metadata block. Provenance here means information about where the citation output came from. The block has four fields:

- `formatter`
- `styleUsed`
- `requestId`
- `warnings`

The stated purpose of the block is to let users see exactly which engine produced each citation. It accompanies each formatted response, whichever of the plugin's 10,000+ CSL styles was requested, such as Vancouver, APA, IEEE or Lancet. Citations are formatted by the `formatCitation` tool, for a single identifier or a batch.